# Review Checklist for Pull Requests to anthropic-sdk-typescript

The CLAUDE.md of the Anthropic SDK for TypeScript records the things reviews most often come back to. Three of them are turned into reviewer checks here.

**Check 1: hand-written lists of generated fields**

- Does the change list generated fields by hand in a place where a missed member would cause a bug?
- If so, is there a tripwire, meaning code that stops compiling when the spec changes the generated type without the hand-written list?
- Has `./scripts/lint` been run? Tripwires are enforced there by `tsc`, not by the test runner.

**Check 2: listeners on the caller's abort signal**

- Is the listener an arrow function written inline? Such a function captures the whole enclosing scope, including the request body and options.
- Could the signal be long-lived? The listener and everything in its closure survive as long as the signal, which keeps all of it from being collected.
- Has the listener been moved into a small separate function taking only what it needs, in the manner of `_makeAbort` in `src/client.ts`?

**Check 3: parallel copies**

This check comes from the rules the Claude SDKs share.

- Stable and beta exist as parallel copies, covering the generated types and the hand-written helpers built over them. Was the twin of the changed code examined for the same change?
- The ways to create a message are also copies. If behavior was added to `create`, were the streaming, parsing, and tool-runner entry points considered? The behavior usually belongs on them too.